One span per request is what a PHP team can expect on its observability platform when it traces calls made with the Anthropic PHP SDK. A span is the trace record for a single operation, and the SDK emits one for each request that it sends. This comes from the SDK's OpenTelemetry tracing support, which applies when the application has registered an OpenTelemetry tracer provider.